**Q: The form for the built-in Microsoft 365 server in Claude Desktop has five fields. What goes in each, and can any stay blank?**

These settings configure the local Microsoft 365 connector in Claude Desktop on 3P:

- **Tenant ID**: your Directory (tenant) ID.
- **Client ID**: the Application (client) ID of the Microsoft Entra app registered for local mode.
- **Azure cloud**: `global` by default, or `us-gov-high` or `us-gov-dod`.
- **Access**: empty for standard read access, or an explicit list of scopes.
- **Sensitivity labels**: empty, or the labels to block.

Tenant ID and Client ID are required, while Access and Sensitivity labels can stay empty. A Microsoft 365 GCC tenant keeps Azure cloud at `global`; the two government values are for GCC High and DoD.